Which figure belongs on the slide? A developer of a Claude-powered sports-recap writer has scores from every round of a cost-cutting project and is inclined to show the best one.

The number to report comes from the final joint confirm. After the prompt work, and after any cheaper setting was promoted by the re-probe, effort is re-sampled around the chosen point at n>=3 for the full (model, prompt, effort) configuration, on held-out cases if any exist. Three adoption gates are registered before the run fires: a quality band around the incumbent configuration's score, a cost margin at a stated pricing basis, and the mechanism, meaning that the predicted cause of the saving appears in the measurements. Per-round scores overstate the combined win, because each selection was made on the data that chose it.